**Apart from paying, requesting and scheduling, what else is in the Versine plugin's toolbox for Claude? Can it work with my contacts?**

It can. The Versine plugin on the Claude marketplace, which lets you send, request and split money with friends from within Claude, has four contact tools: `add_contact`, `find_contact`, `list_contacts` and `update_contact`.

It also offers seven other tools: `get_balance`, `get_gifts`, `get_permissions`, `get_status`, `list_activity`, `list_my_actions` and `submit_feedback`. Versine's listing says that Claude can check your balance and recent activity and find a contact, which matches the names `get_balance`, `list_activity` and `find_contact`. You choose what Claude may do through fine-grained permissions in the Versine app settings.